A client tool that your code runs for the Claude API can break, and Claude can also send a call that isn't valid, such as one lacking a required parameter. Either way the `tool_use` block still needs an answer. Mark that answer as a failure by returning a `tool_result` block whose `is_error` field is `true`, as in this reply to an invalid call:

```json
{
  "type": "tool_result",
  "tool_use_id": "toolu_01A09q90qw90lq917835lq9",
  "content": "Error: Missing required 'location' parameter",
  "is_error": true
}
```